**A code sample for the Anthropic Rust SDK says "with the `vertex` feature." What am I supposed to do with that? Is it a setting on the client?**

It's a Cargo feature, an optional part of the `anthropic` crate that you switch on through Cargo. You don't set it on the client. The command follows one pattern, `cargo add anthropic --features <feature>`, with the feature's name in the last position. In your case:

```bash
cargo add anthropic --features vertex
```

That adds the client for Claude Models on Google Cloud (Google managed), which you import from `anthropic::platforms::vertex`. The same pattern covers the other optional parts, such as `admin` for the Admin API or `test-util` for the mock client. The Rust SDK is in beta, so minor releases before version 1.0 can include breaking changes.